# One PHP statement, several HTTP requests

A call in the Anthropic PHP SDK does not always map to a single request to the Claude API. Pagination and retries both add traffic that the calling code never spells out, and the SDK offers two ways to see it.

**Pagination.** The Claude API splits the results of its list methods into pages. Every list response in the PHP SDK carries an auto-paginating iterator, which spares the developer from asking for the next page by hand.

```php
$client = new Client();

$page = $client->beta->messages->batches->list(limit: 20);

foreach ($page->pagingEachItem() as $item) {
    echo $item->id, PHP_EOL;
}
```

This loop looks like a walk over local data, but `pagingEachItem()` goes back to the network for more pages. It covers the current page and all the pages that follow. Its counterpart, `getItems()`, stops at the items of the page already fetched.

**Retries.** A failed request may be attempted again by the SDK's retry loop, so one logical call can consist of more than one HTTP attempt.

**Seeing the traffic with spans.** Once the application has registered an OpenTelemetry tracer provider, the SDK produces a span for each request it sends. Those spans can then be forwarded to an observability platform.

**Seeing the traffic with middleware.** Middleware is application code that wraps every HTTP request of the client and hands it on through a closure named `$next`. It sits inside the retry loop and executes once per attempt, so a counter placed there rises on every retry. It also sees failures as ordinary responses: `$next` returns a response whatever the HTTP status, and the SDK's typed exceptions are thrown only once the entire chain has returned. A 4xx or 5xx response can therefore be examined, or swapped for another, before the caller hears of it.